**Someone on my team says Claude Models on Google Cloud (Anthropic managed) forces our Go project onto `/v2` of the Anthropic SDK. We're not ready for that migration. True?**

Not true. A project still on the bare module path (the one without `/v2`) can use Claude Models on Google Cloud (Anthropic managed), provided the SDK is v1.83.0 or later:

```bash
go get github.com/anthropics/anthropic-sdk-go
```

```go
import "github.com/anthropics/anthropic-sdk-go/googlecloud"
```

The rule you do have to follow is consistency. Mixing bare-path and `/v2` imports doesn't compile, so you can't add `github.com/anthropics/anthropic-sdk-go/v2/googlecloud` while other files stay on the bare path. Pick one path for every import. The `googlecloud` client is in beta.